Removing `strict: true` and `output_config.format` from requests, and adding output validation in your own code, is a required migration step for one group of users moving from Claude Opus 5.5 to Claude Fable 5.2. Those two settings belong to structured outputs, a feature the group has on Claude Opus 5.5 and loses on Claude Fable 5.2. The group is organizations that use customer-managed encryption keys, abbreviated CMEK.